**Lab: deciding in Python whether to keep a channel ID after failed setup**

In this lab you classify error bodies from the Claude Tag API's Slack channel setup request. The API is a beta for Claude Enterprise organizations (header `anthropic-beta: experimental-claude-tag-2026-10-21`). The sample body, shown without its `request_id`, comes from a request that named a model the organization isn't offered.

```python
body = {
    "type": "error",
    "error": {
        "type": "invalid_request_error",
        "message": "settings.model: must be a model the organization is offered",
        "details": {
            "error_code": "slack_channel_set_up_settings_refused",
            "slack_channel_id": "slch_011CZkZmRt4vNq8sHbYw2KdX",
        },
    },
}

def next_step(body):
    details = body["error"].get("details", {})
    code = details.get("error_code")
    if code in (
        "slack_channel_set_up_settings_refused",
        "slack_channel_set_up_environment_not_found",
    ):
        return details["slack_channel_id"], "correct the setting"
    if code == "slack_channel_set_up_settings_conflict":
        return None, "send setup again if still needed"
    return None, "handle by code or HTTP status"
```

**Step 1.** Call `next_step(body)`. It returns the ID, because the channel remains set up with nothing stored. The message follows the pattern `settings.{setting}: {reason}`, so it identifies the setting to fix. After the fix, either change the channel's settings or resend the setup request.

**Step 2.** Replace the code with `slack_channel_set_up_environment_not_found`. That error's message is `settings.environment_id: names no environment the organization can use`. The function takes the same branch, since the channel's state and the two recovery options match.

**Step 3.** Try `slack_channel_set_up_settings_conflict`, which comes with status `409`. The function discards the ID on purpose. An overlapping change caused the failure and might have removed or replaced the channel. The request stored no setting, apart from the reply mode exception, and its message says that the settings changed, the place (a channel or workspace) was removed, or the channel changed while it ran.